**Q: A beta flag works in my friend's account but mine gets a 400 about the `anthropic-beta` header. He insists that message means I misspelled it. Is he right?**

He might be, but the message can't prove it. The Claude API returns this 400 `invalid_request_error` text in two situations:

```
Unexpected value(s) `<value>` for the `anthropic-beta` header.
```

One is a value that does not exist, which is what a misspelling produces. The other is a real value that is not enabled for your organization. The wording is identical in both, so nothing in it separates them.

Compare your header value with his, character by character. If they match and his calls succeed under a different organization, the remaining explanation is that the beta isn't enabled for yours. Retrying won't help in either case.